# Worked example: a release script for a Claude Code mod

A mod is a Claude Code plugin whose code registers event handlers. This script tests the mod in `./first-mod`, validates it, and tags it, stopping at the first command that fails.

```bash
set -e
claude plugin test ./first-mod
claude plugin validate ./first-mod --strict
claude plugin tag ./first-mod --message "first-mod release %s"
```

**Testing.** `claude plugin test` works without a session, a sign-in, or a network connection, so this step runs on a machine with no Claude Code login. It collects every file under `./first-mod` with a name ending in `.test.ts` or `.test.tsx` and runs it. A failing test gives exit status 1, and `set -e` ends the script there. Run from inside the mod's folder, the command needs no argument, because the directory defaults to the current one.

**Validating.** Unrecognized fields and missing metadata are tolerated by the runtime and ordinarily produce only warnings. `--strict` treats those warnings as errors, so the run fails on them before anything is tagged.

**Tagging.** For version 1.0.0, the annotation becomes `first-mod release 1.0.0`, because `%s` stands for the version. Without `--message` (short form `-m`), the annotation would use the default `<name> <version>`.

The tag step can still stop the script. `claude plugin tag` exits `1` with a printed reason when it can't tag safely, commonly because no `version` is set in `plugin.json` or the marketplace entry, because the tag already exists, or because the working tree is dirty. The script leaves out `-f, --force`, which would skip the dirty-working-tree check and the existing-tag check.